**Q: When I kick off a task from `claude agents`, where does it get its configuration? Is there one global setup that all background sessions share?**

Each session's configuration depends on how you started it. Agent view, the Claude Code screen you open with `claude agents` (currently a research preview), manages background sessions, which are full Claude Code conversations that keep running without a terminal attached. A background session takes five things from where and how you dispatched it: its settings, its provider, its permission mode, its model, and its effort level.

So the directory the session runs in matters, the shell you dispatched from matters, and the route matters too. Backgrounding an existing conversation with `/bg`, running `claude --bg`, and dispatching from an agent view opened with default flags can each produce a differently configured session.